**Do we have to relearn how the history check works for Claude Mythos 5.2, or do our Claude Fable 5.1 notes still hold?**

Your notes hold, with one correction. Claude Mythos 5.2 and Claude Fable 5.2 follow the same prefix-check behavior as Claude Fable 5.1. That check compares the conversation before each replayed `thinking` block with what the block's `signature` recorded. An edit is a 400 with `prefix_mismatch_behavior` set to `"error"` and a `prefix_binding_mismatch` drop with `"drop_block"`.

The correction concerns the unset case. On the two 5.2 models, leaving the field unset turns a failed check into a 400 on every account, so there is no record-only mode that merely lists `thinking_mismatch_allowed`. Which models read whose blocks is a separate question, the model check, with its own list for the 5.2 models.